**Q: If I leave the models field blank on a new tier, users get every model, right?**

It's the opposite. On a self-managed seat tier in Claude for government (one your organization creates), the **Allowed models** setting controls which Claude models users on the tier may use, and leaving it empty gives them no model access at all. You need to choose the models you want them to have.

Watch for deprecated models while you choose. Claude Desktop's model picker leaves out any model marked **Deprecated**, so those entries won't show up for users there. Allow at least one model on the tier that isn't marked Deprecated.